A product designer was handed a provisioned pocket computer at work and wants to know what is on it, especially which program talks to the Claude app on her laptop.

Her M5Stack Cardputer-Adv runs the Cardputer Buddy app bundle from the cwc-makers plugin, and the cardputer-buddy skill lists three apps in its `/flash/apps/` directory:

```
└── apps/
    ├── claude_buddy.py  BLE client → Claude Desktop's Hardware Buddy
    ├── hello_cardputer.py
    └── snake.py
```

The one she is looking for is `claude_buddy.py`, a BLE client that connects to Claude Desktop's Hardware Buddy. The other two files are `hello_cardputer.py`, the smallest example of keyboard polling, font and exit conventions, and `snake.py`, the Snake app. Together they make up the Claude Buddy, Hello and Snake bundle that onboarding installs on the device.